A logistics company has set up a workspace for a new route-planning project. Tomasz, who administers the company's Anthropic organization, wants to attach that workspace to a service account that already exists. He has an Admin API key saved in his password manager and plans to use it.

The call he needs is the Claude API's Add Workspace To Service Account endpoint, documented in the beta API reference:

```
POST /v1/organizations/service_accounts/{service_account_id}/workspaces
```

He replaces `{service_account_id}` with the ID of the service account. The saved key will not work, because this endpoint does not accept Admin API keys. It requires an OAuth access token with the `org:admin` scope. Tomasz can get one by running `ant auth login --scope org:admin`, or the token can come from a workload identity federation rule.